**Glossary: five terms for working with Claude API betas**

**Beta name.** The string that switches on an experimental Claude API feature, sent in the `anthropic-beta` header or through the Python SDK's `betas` parameter. It typically has the form `feature-name-YYYY-MM-DD`: the feature first, a date last. `mcp-tunnels-2026-06-22` and `managed-agents-2026-04-01` both fit.

**Date suffix.** The `YYYY-MM-DD` ending of a typical beta name. It records when that beta was released. The suffix belongs to the name, which is always sent exactly as the feature's documentation gives it.

**Error body.** The structured JSON that the Claude API returns alongside an HTTP status code. For a bad beta header the status is `400`, and the body has three top-level keys:

| Key | Content |
| --- | --- |
| `type` | `"error"` |
| `error` | An object with its own `type` (`"invalid_request_error"`) and a `message` |
| `request_id` | An identifier for the request, such as `req_011CcnGfC9fELffo2EALu4Wd` |

The key `type` therefore occurs twice. The outer one says that the body is an error, and the inner one says which kind.

**Typed exception.** The SDK's means of handling errors in application code. The Claude API itself supplies HTTP status codes, the error response shape and request IDs, while the SDK adds exception types that a program can catch.

**Release notes.** The place on Claude Platform where updates to beta features are announced. They matter because a beta is experimental: it may have breaking changes with notice, be deprecated or removed, have different rate limits or pricing, or be unavailable in some regions.